A two-person studio sells a tool that drafts podcast show notes with the Claude API. They have never written automated checks for the output, and they assume this blocks all cost work.

It blocks only half of it. The `/claude-api cost-optimize` workflow sorts cost levers into two kinds. Free wins lower the bill without lowering output quality: prompt caching, input-token hygiene, loop hygiene, output-token hygiene and batch processing. These are safe to propose with no eval, so the work continues.

Tradeoffs exchange cost for intelligence: budgets, effort, model choice and multi-model architectures. Each changes what the model can do, so each is marked "needs an eval before applying". The report flags the missing eval prominently, and the studio is asked what outcome check it can supply. Caching and batching can be proposed now, while a move to a cheaper model waits for an eval.